The cold-start-interview skill, which sets up the corporate-legal plugin in Anthropic's claude-for-legal repository, saves the completed practice profile here:

```
~/.claude/plugins/config/claude-for-legal/corporate-legal/CLAUDE.md
```

It uses the template at `${CLAUDE_PLUGIN_ROOT}/CLAUDE.md` as the section scaffold for that file. When run with `--new-deal`, the flag for per-deal setup, it writes this file:

```
~/.claude/plugins/config/claude-for-legal/corporate-legal/deals/[code]/deal-context.md
```